# Troubleshooting delegated smart reports access in Claude Enterprise

On Claude Enterprise plans, delegated access lets non-admin members run smart reports, which show how the organization uses Claude, for a chosen scope of groups, departments, or cost centers. Scopes are set on the **Manage access** screen under **Analytics > Smart reports**. Its button appears only for Owners, Primary Owners, and custom roles with both the **Analytics** and **Identity & Access** permissions.

**A name is greyed out under Add people.**
Cause: the member isn't on the **Custom roles** access level. Every custom role depends on that level, including the automatic **Smart Reports delegates** role.
Fix: change the level in **Organization settings > Members**, or in your identity provider if it sets access levels. Then close and reopen **Manage access** and add the person.

**A member has the permission through one of our own roles but has nothing to report on.**
Cause: the **Smart Reports delegated admin** permission doesn't include a scope.
Fix: open **Manage access**, add the person, and choose what they can report on. This is needed for each person individually.

**A group, department, or cost center is missing from a delegate's row.**
Cause: the group was deleted, or the department or cost center value no longer exists. Such values disappear from the row and from the person's selections.
Fix: open the row and choose new values.

**A delegate's report was refused.**
Cause to check: the delegate tried to run it with a selection that no longer exists. Claude refuses reports of that kind.
Fix: the delegate can pick again and run the report with a current selection.